**Orchestration risk: `audio_urls` against a four-step chain**

`audio_urls`, the voice reference parameter of Seedance 2.0 R2V (reference-to-video), is one parameter on one API call. The QuickDesign skill's voice-continuity reference uses that point to argue against the alternative for keeping a voice consistent across segments, a chain of clone → TTS (text-to-speech) → silent generation → lipsync. Each of those steps is a separate API call, the reference notes, and one transient failure stalls the whole pipeline.